A technical writer has spent hours restructuring a docs site with Claude Code. Checking `/usage`, she finds a phrase that was not there in the morning and assumes that she broke something:

```text
1 expected rebuild (compaction or tool-result clearing)
```

This belongs to the `Prompt cache (main)` line, available in Claude Code v2.1.251 or later. Normally, a request that re-processes content the prompt cache already held counts as a miss. When Claude Code has itself just rewritten the conversation, either by compaction or by clearing old tool results from context, it counts the same kind of miss as an expected rebuild instead.

The phrase was missing earlier because this part appears only after at least one expected rebuild has happened. If she wants to look for cache invalidation with other causes, the separate misses count on the same line is the number to read.